**The full ARN as a substitute for a profile ID**

The ARN form of an inference profile identifies a Claude model on Amazon Bedrock's `bedrock-runtime` endpoint just as the short ID does. It follows this template:

```text
arn:aws:bedrock:{region}:{account-id}:inference-profile/{inference-profile-id}
```

The last segment is the short ID, for example `global.anthropic.claude-opus-5-6` for Claude Opus 5.6. Bedrock's own 400 error for a model ID without a prefix points to both options, telling you to retry with "the ID or ARN of an inference profile that contains this model."